An IP paralegal at a jewelry brand has found copies of a pendant across several online shops and needs to know where to file a report on each one.

Send mode of the cease-desist skill, in Anthropic's ip-legal plugin from the claude-for-legal repository, names these marketplace reporting programs as a parallel track to a cease-and-desist letter:

- **Amazon Brand Registry**: trademark and copyright takedown, and counterfeit removal.
- **Etsy IP Infringement reporting**: trademark, copyright and patent forms.
- **eBay VeRO**: the Verified Rights Owner program.
- **Alibaba IPP**: the IP Protection Platform.
- **TikTok Shop IP Protection**.
- **Shopify DMCA / trademark reporting**.

The skill presents these as faster and cheaper than a letter or litigation, and as requiring neither. For copies on eBay the paralegal would use VeRO, and for a Shopify-hosted storefront, Shopify's DMCA or trademark reporting.